**Q: Is there a separate exception for each server-side failure on the Claude API, one for 500 and another for 529 overloaded?**

One class covers every status of 500 or higher. The Anthropic Python, TypeScript and Ruby SDKs raise `InternalServerError`, the Java and PHP SDKs throw `InternalServerException`, and the C# SDK throws `Anthropic5xxException`. That range includes 500 (an Anthropic service issue) and 529 (the API is temporarily overloaded), and both are retryable.

When you need to tell them apart in Python, read the error's `.type` property, which holds the API error type string. A 500 carries `api_error` and a 529 carries `overloaded_error`.

```python
except anthropic.InternalServerError as e:  # >=500
    if e.type == "overloaded_error":
        ...
```